Cash that a household has committed to private funds but not yet been called for is not deployable in a rebalance. Claude therefore queries any connected tool for upcoming private-fund capital activity first, subtracts those obligations, and flags near-term calls next to the affected cash figures instead of silently absorbing them. Sometimes no data comes back: no such tool, one that errors or refuses, or an uploaded export. Then the gap is noted once for a household holding private funds, and no account's cash is assumed to be a call reserve. Anthropic's Claude for Financial Advisors plugin sets this out in its portfolio-rebalance-review skill.